**How to stream a web-search answer with the Claude Python SDK**

To print a search-backed answer while Claude writes it, combine the Python SDK's `client.messages.stream()` helper with the web search tool on the Messages API.

1. Create a client with `anthropic.Anthropic()`.
2. Add the web search definition to the `tools` list. It has a `type` of `web_search_20250305`, a `name` of `web_search`, and here a `max_uses` of 5.
3. Open the stream in a `with` block and loop over `stream.text_stream`.

```python
import anthropic

client = anthropic.Anthropic()

with client.messages.stream(
    model="claude-opus-5-6",
    max_tokens=1024,
    tools=[{"type": "web_search_20250305", "name": "web_search", "max_uses": 5}],
    messages=[
        {"role": "user", "content": "What is the weather like in New York City today?"}
    ],
) as stream:
    for text in stream.text_stream:
        print(text, end="", flush=True)
```

A sample run of this request on `claude-opus-5-6` completed within that one stream. The search request, the results it returned and the final answer were all delivered before a `message_delta` event reported `end_turn` as the stop reason, with `message_stop` as the last event.

That `message_delta` event also shows how many searches ran. Look in its `usage` object under `server_tool_use`, where the sample has `"server_tool_use":{"web_search_requests":1}`. The same object reports `input_tokens`, `cache_creation_input_tokens`, `cache_read_input_tokens` and `output_tokens`. In the sample, those four values were 10682, 0, 0 and 510.